A typo in a config file left a car-wash booking assistant pointing at an agent ID that doesn't exist. The developer wants her preflight check to say so in a short, readable message.

She can retrieve the Claude Managed Agents agent with the `ant` CLI and reduce any error to its message:

```bash
ant beta:agents retrieve --agent-id agent_011CZZVDfwpymJkThABEftc3 \
  --transform-error error.message --raw-output
```

`--transform-error` cuts the error response down to the `error.message` field, and `--raw-output` prints that field without quotes. For an ID that belongs to no agent, the output is:

```text
GET "https://api.anthropic.com/v1/agents/agent_011CZZVDfwpymJkThABEftc3": 404 Not Found
Agent not found.
```

The line with the method, URL and status still appears above the message. Both lines go to stderr, and the command exits with code 1. Should the transform match nothing, the whole response body is printed.